One model separates the advisor options of a Claude Opus 4.6 executor from the 17 open to a Claude Sonnet 4.6 executor: Sonnet 4.6 itself, which Opus 4.6 does not accept. The remaining 16 are valid, namely Haiku 5.5, Sonnet 5, 5.5 and 5.6, Opus 4.6 (`claude-opus-4-6`), 4.7, 4.8, 5, 5.5 and 5.6, and Mythos and Fable 5, 5.1 and 5.2. These lists belong to the Claude API's advisor tool (beta), in which the executor performs the task and the advisor contributes a plan or course correction.